"The AI Investment Firm", Anthropic's guide to using Claude at investment firms, attaches one assumption to every example it outlines. A person reviews and approves the work before it goes to a client, gets filed, or is acted on. The assumption is stated for all of the guide's examples, not for a subset of them.